**SMART launch context scopes**

The `launch` scope in SMART on FHIR provides EHR (electronic health record) launch context, and the token response then includes `patient` and `encounter`. Two related scopes cover standalone selection: `launch/patient` returns `patient`, and `launch/encounter` returns `encounter`. The pair `openid fhirUser` supplies user identity instead, delivered as an `id_token` with a `fhirUser` claim. These scopes and their token-response fields are documented in the fhir-developer skill of Anthropic's Claude for Healthcare plugin.